# Troubleshooting: a connector fails to connect after a restart

**Applies to:** the Tunnels API of the Claude API, in research preview (requires `anthropic-beta: mcp-tunnels-2026-06-22`; may change without a deprecation period).

**Symptom.** Someone rotated a tunnel's connector token with `POST /v1/tunnels/{tunnel_id}/rotate_token`. For a while nothing seemed to change and the connector stayed up. Later the connector was restarted, and now it cannot connect.

**Cause.** Both halves of the symptom follow from how rotation works. The Rotate Tunnel Token endpoint leaves established connections alone, so the running connector was never cut off. What rotation does is invalidate the old token for new connections. A restart requires a new connection, and a connector still configured with the pre-rotation token is presenting a value that has been invalidated for that purpose.

**Fix.** Configure the connector with the new value and start it again. The fresh token came back in the 200 response to the rotation call, a `BetaTunnelToken` object with the fields `id`, `tunnel_token` and `type` (the last one set to `"tunnel_token"`).

**Check the tunnel.** The `tunnel_id` path parameter, a string in the form `tnl_...`, decides which tunnel's token is rotated. When several tunnels exist, compare the ID used in the rotation call with the tunnel this connector serves, so that the connector receives the value returned for its own tunnel.

**Prevention.** Treat updating the connector's configuration as part of the rotation itself. A connection that survives the rotation is no evidence that the old token will work on the next start.